**`Validation failed` from `claude plugin validate`**

`Validation failed` is what `claude plugin validate` reports when a Claude Code plugin manifest (`plugin.json`) has a type mismatch, a path that is missing, a path that escapes the plugin root (the plugin's top-level directory), or an unknown key inside a `userConfig` option, `channels` entry, `lspServers` config or `monitors` entry. The result predicts load-time behavior, because Claude Code reports the same problem when it loads the plugin.